An empty `resources` object is a valid capability declaration in the Model Context Protocol (MCP) 2026-07-28 specification:

```json
{
  "capabilities": {
    "resources": {}
  }
}
```

It fits a server that supports resources but neither optional feature: `listChanged` (notifications when the list of available resources changes) or `subscribe` (update notifications for specific resources). The two features do not depend on each other, so a server may advertise either one alone, both together, or neither.